A quarter (25%) of interactive sessions began in bypass permissions mode, and 62% of users had at some point either clicked "don't ask again" on Bash or used `bypassPermissions`. Anthropic published these two figures on August 7, 2026, as part of its case that manual review can become habitual. The product they describe is Claude Code.